**Can Claude Code's review actually fix what it finds, or does it only list problems?**

It can apply the fixes. Claude Code 2.1.152 made `/code-review --fix` apply the review's findings to your working tree once the review is finished. In that mode it surfaces suggestions about reuse, simplification and efficiency.

```
/code-review --fix
```

In 2.1.152, `/simplify` invoked `/code-review --fix`. That link did not last: 2.1.154 changed `/simplify` to run a cleanup-only review and apply its fixes, instead of running the full `/code-review --fix` bug-hunting review.